**Our Sentry autofix agent got a webhook, started a session, and then just sat there with no pull request. Could a tool permission cause that?**

Yes, it could. In the Sentry autofix quickstart for Claude Managed Agents (`managed-agents/sentry-autofix` in `anthropics/claude-quickstarts`), a webhook starts each session, so it runs unattended. If a tool's permission drifts to `always_ask`, a call to that tool parks the session while it waits for approval. Nobody is there to answer, and no pull request opens.

The README lists this among the quickstart's known limitations, under MCP tool permissions after agent updates. Open the Managed Agents Console and confirm that the five Sentry MCP tools are enabled with **always allow** and that the rest of Sentry's tools remain disabled.